A logistics analyst at a freight company keeps her shipment records in a Spanner database. She knows exactly what she wants to find out about last month's late deliveries, but she would prefer to ask in ordinary sentences. She looks through the Claude Marketplace for something that fits.

The Spanner plugin answers that goal. Its listing describes its purpose in one line: "Connect and interact with Spanner data using natural language." Natural language here means everyday written words, so the plugin is aimed at people who want to reach Spanner data by describing what they need.

To find it, she can look under the Databases category, where the Claude Marketplace lists the Spanner plugin, or open its page directly at https://claude.com/marketplace/plugins/spanner. That page has an "Add to Claude" link, which opens in a new tab.